**Q: People at my company keep signing up for Claude on their own, and I'm tired of chasing them with invitations. Can they just find our organization themselves?**

Yes, through organization discovery, available for Claude Team and Enterprise organizations. After you enable discoverability, a colleague whose email domain matches yours can see your organization while signing up and request to join it. Nobody has to send them an invitation.

You decide how much control to keep. The organization can be configured to add these colleagues automatically, or to hold each request until you approve it. Both conditions have to be met for discovery to work: discoverability must be enabled, and the person's email domain must match.